**`/status` says "no setting in the server response could be applied as written". What happened?**

Claude Code rejected your organization's whole server-managed payload (Team and Enterprise settings delivered from the claude.ai console), applied none of it, and left its cache untouched. That happens only when three conditions all hold: every setting fails validation, none of them falls back to a stricter value, and the payload contains a key other than `cleanupPeriodDays` or `desktopSessionCleanupPeriodDays`.

The startup notice, `/status`, and `claude doctor` report the failed load with the cause `no setting in the server response could be applied as written`, and that entry tells you which policy the session is running on. Clients that enforce fail-closed startup with `forceRemoteSettingsRefresh` exit at startup instead.